**Q: Our cron job was touching the `--hold-idle-file` file every minute, and the Claude Code self-hosted runner released the session anyway. I thought a fresh file guaranteed the hold?**

It doesn't. A hold keeps an idle session for processes it left on the host, but it can end even while the file keeps changing, in cases such as these:

- **Past the cap:** `--max-hold-min` runs out. Raise it to hold longer.
- **Forced releases:** you set `--retire-at`, `--defer-shutdown-max-min`, or `--kill-session-after-min`, and that limit arrives. Set a later limit to hold longer.

Compare these flags with how long your jobs take. Holds require Claude Code v2.1.311 or later, and self-hosted environments are in public beta on Team and Enterprise plans.